Thinking and the final answer are not mixed into one string in a Claude API response; they come as separate content blocks. A Rust program that wants only the thinking, for instance to log it, loops over `message.content` and ignores the `ContentBlock::Text` entries, which hold the answer in `block.text`. In the beta Rust SDK, the variant to match is `ContentBlock::Thinking`, and the text is in `block.thinking`.

```rust
for block in &message.content {
    match block {
        ContentBlock::Thinking(block) => eprintln!("{}", block.thinking),
        _ => {}
    }
}
```